**`output_config` and Structured Outputs in the Anthropic Java SDK**

`output_config` joined the message create params in Anthropic Java SDK 2.12.0 (2026-01-29). In that version the SDK migrated to sending the message format in `output_config` rather than in `output_format`, and it added support for Structured Outputs in the Messages API. Structured outputs had first appeared as a beta in version 2.11.0, released on 2025-11-14.